A hackathon team making a chess-puzzle generator has just run `cma-server-admin bootstrap` against a self-hosted Claude Managed Agents server and wants one throwaway worker, the process that runs the agent's tools, going tonight. A teammate is about to paste the printed start command into the terminal already in use.

For a local experiment the steps differ. Open a new shell where `ANTHROPIC_API_KEY` isn't set, which keeps the server API key out of the worker's variables. Run the three printed `export` lines (`ANTHROPIC_BASE_URL`, `ANTHROPIC_ENVIRONMENT_ID`, `ANTHROPIC_ENVIRONMENT_KEY`) there. Then use these commands rather than the printed one:

```bash
mkdir -p "$HOME/cma-workspace" "$HOME/.config/cma"
cat > "$HOME/.config/cma/worker.inputrc" <<'EOF'
$include /etc/inputrc
set disable-completion on
EOF
histchars= HISTFILE=/dev/null INPUTRC="$HOME/.config/cma/worker.inputrc" \
  ant beta:worker poll --workdir "$HOME/cma-workspace"
```

The `mkdir` is required because the worker doesn't create its working directory. The agent can read whatever the user can, so a disposable machine is preferable, and this worker serves experiments only.